# Code review: parsing List Effective Spend Limits in Python

The change under review handles responses from `GET /v1/organizations/spend_limits/effective`, the beta Claude API endpoint that lists member limits and spend for Claude Enterprise organizations only. It is plain Python without an SDK. `status` is the HTTP status and `body` is the parsed JSON.

```python
def remaining(status, body):
    if status != 200:
        raise RuntimeError(body["error_code"])
    return [int(r["amount"]) - int(r["period_to_date_spend"]) for r in body]
```

**The error path is wrong.** The endpoint's own code is nested at `error.details.error_code`, not at the top level. The function should also cope with failures other than `organization_type_not_supported`, because any method can return the API's general HTTP errors.

**The body is not a list.** A 200 response is an object whose `data` field holds the rows and whose `next_page` field holds the cursor. Ignoring the cursor drops every member after the first page.

**The arithmetic breaks on real values.** Both money fields are strings in the minor unit of `currency`. A USD row for the `daily` period can show `"amount": "50000"` beside `"period_to_date_spend": "12050.5"`, and `int("12050.5")` raises an exception. `amount` can also be `null`, meaning no limit applies for that period.

```python
from decimal import Decimal

def remaining(status, body):
    if status != 200:
        details = (body.get("error") or {}).get("details") or {}
        raise RuntimeError(f"{status}: {details.get('error_code')}")
    left = [
        Decimal(r["amount"]) - Decimal(r["period_to_date_spend"])
        for r in body["data"]
        if r["amount"] is not None
    ]
    return left, body["next_page"]
```

One caveat remains for callers: `period_to_date_spend` reads `"0"` when the spend reading is temporarily unavailable, so a zero does not prove that nothing was spent.